**Architecture decision record: one OAuth app for both the website and the connector**

**Context.** Our product has a website and a connector, and both will support Sign in with Claude. The feature is in beta, so its endpoints, parameters, and behavior can change. After sign-in, the browser returns to a redirect URI, which is an address either in the product or on the connector's authorization server. Ours differ between the two. One proposal was to create an OAuth app in the Claude Console for each.

**Decision.** We will create a single production app, register both redirect URIs on it, and keep sign-in on that app for the life of the integration.

**Reasoning.** The user identifier, `sub`, is specific to each app. The same person gets a different `sub` from each of two apps, so someone who uses both the website and the connector could end up with two accounts. Differing redirect URIs don't require a second app, because the extra one can be added on the app's **Settings** tab.

**Implementation.**

1. Choose the client type.
2. On the Console's OAuth apps page, click **Create**. Enter the **App name** that users see when they approve a sign-in, select only **Sign in with Claude for individuals** under **What the app can do**, set **Authentication mode** to the chosen client type, and put the website's address in **Redirect URI**.
3. Accept the Linked Identity Terms, which govern signing in with Claude, on the organization's behalf, and complete the form.
4. Add the connector's redirect URI on the **Settings** tab and click **Save changes**.
5. Set up client authentication if the app is a confidential client (one with a back end).
6. Write the sign-in code, test it, and publish the app.